**My orchestrator hands work to a side-agent that runs for about 15 minutes, and when control comes back the Claude prompt cache is cold. What's the fix?**

The default cache lifetime, or TTL, is 5 minutes, so the entry expires while the side-agent works. Request the 1-hour duration on the breakpoint:

```json
"cache_control": {
  "type": "ephemeral",
  "ttl": "1h"
}
```

It carries additional cost and is available on every platform that supports prompt caching. It fits prompts likely to be used less often than every 5 minutes but more often than every hour. A side-agent that takes longer than 5 minutes is one such case. A long chat conversation where the user might not respond within the next 5 minutes is another.